The Feature Lifecycle and Deprecation policy of the Model Context Protocol (MCP) sets out how a feature of the MCP specification is deprecated and later removed. It also defines the obligations that deprecation and removal create for SDKs. The policy was adopted through SEP-2596, where SEP stands for Specification Enhancement Proposal, and any change to the policy itself is made through a Process SEP.